Priya maintains a logistics backend and asked Claude Code to hand a long dependency audit to a helper while she kept working. Partway through, the helper stopped and the transcript showed this line:

```text
Agent terminated early due to an API error: <error detail>
```

The helper is a subagent, a separate agent that Claude delegates a task to. The message means the subagent's API request failed terminally, so it stopped before finishing the audit. Typical causes are a usage limit being reached or the retries for a server error running out.

This message exists in Claude Code v2.1.199 and later. On earlier versions the API error text went back to Claude as if it were the subagent's result, so a colleague of Priya's on an older build would not see this labeled failure.